Controlling the settings of a retry model on the Claude API means naming that model yourself. Up to three named models run in the order given, each with an entry for its own settings, and this works under both `server-side-fallback-2026-06-01` and `server-side-fallback-2026-07-01`. The alternative gives up that control: the category of the refusal selects a single model, using per-model routing that Anthropic sets and may revise, and no entry exists to configure. The 2026-06-01 beta rejects that alternative with a 400 error. In server-side fallback (beta), these are the list form of `fallbacks` and `fallbacks: "default"`.